**Beginner question about HIPAA and Claude's strict tools: a request has messages and it has tool definitions. Does it matter which one carries health information?**

It matters a great deal. Protected health information (PHI) should appear only in message content, meaning the prompts you send and the responses Claude returns, where HIPAA safeguards protect it. PHI must never go into tool schema definitions.

Strict tool use is the mode where `strict: true` makes a tool's inputs follow its `input_schema`, and it is HIPAA eligible on that condition. In practice, let the schema describe shape only, such as a generic property typed as a string, and let the sensitive values travel in the conversation. The Claude API caches compiled schemas separately, without the same PHI protections.